**Do I have to switch reasoning on for Claude Sonnet 5? And who picks how long it thinks?**

You don't need to enable anything. Claude Sonnet 5 uses adaptive thinking, and it is on by default. Under adaptive thinking, the model itself decides how much to think. Your control is the `effort` parameter, which steers the depth of that thinking.

You may come across a second term, extended thinking. That name refers to the manual mode on earlier Claude models, controlled with `budget_tokens`. The two work differently: extended thinking has the developer set a budget by hand, whereas adaptive thinking on Claude Sonnet 5 leaves the amount to the model, guided by `effort`.